# Walkthrough: reattaching to a Claude Code session right after an update

Suppose Claude Code updates while several background sessions sit idle. These sessions run without a terminal, appear in agent view (`claude agents`, research preview), and have their processes started and restarted by a supervisor. This sequence shows what releases v2.1.206 through v2.1.210 changed at each stage.

**Stage 1: the binary is replaced.** A process that was already running loses its own binary to the update. Version 2.1.208 allowed it to start the supervisor anyway, using the installed `claude` launcher or the newest version on disk. Before that, it failed until you restarted Claude Code.

**Stage 2: idle sessions move forward.** Once the supervisor has restarted into the new version, the remaining idle sessions follow. Version 2.1.206 restarted them onto the new version in the background, replacing a pace of a few per minute. The reverse move was ruled out in v2.1.208: a supervisor on an older version never puts an idle session started by a newer version onto its older binary.

**Stage 3: you attach.**

```bash
claude attach <id>
```

If the background service is still starting or reconnecting, v2.1.210 made this command wait, ending the `job not found` and `still starting` failures for that case. A terminal resize during a slow attach was applied on completion, and a session that finished meanwhile was reported as exited.

**Stage 4: the process starts.** For a session whose process had stopped, v2.1.208 displayed the last screenful of transcript during startup in place of a lone `Session is starting` note.